**Q: How fast should we notice a misbehaving agent, and where does the clock start?**

Anthropic's Zero Trust for AI Agents guide sets a target of detection within an hour for critical systems. It defines detection speed as how quickly your team becomes aware that an agent is behaving unexpectedly, measured from anomaly occurrence to human awareness. The clock therefore starts when the anomaly happens and stops when a person knows about it. The guide's reason for tracking this is that the difference between minutes and days translates directly to damage contained. The one-hour target is stated for critical systems specifically.